**Deciding a verdict when the user's groups or app can't be determined**

An allow or deny verdict is still expected when a request doesn't say which groups a user is in or what kind of app was used. A Claude Enterprise team building an Inference hooks server should therefore pick a fallback for both gaps. Unknown membership arrives as a null or absent `actor.groups`, and it must not be read as the empty list that means no groups. An app that is unknown, or outside the listed kinds such as `"web"` and `"ide"`, arrives as a null or absent `source.client`.